**I'm new to agents, and the `app/` folder in the single-agent-loop-kit support-desk example looks like a tidy template. Can I copy it to start my own support bot?**

Don't. The example's README in Anthropic's single-agent-loop-kit repository warns directly against copying `app/` as a starting point. That folder is the "before" system: a router plus six subagents, where each subagent has its own prompt, its own tools and its own context. It exists to be audited, and its gaps were left in on purpose so that the audit has something to find. Read it as the system the kit examines at the start, and expect it to contain weaknesses.